To analyze and manage ads on a particular platform from Claude, there is a matching skill that works through Windsor.ai. Meta's Facebook and Instagram placements use `facebook-ads`, and Bing Ads (Microsoft Advertising) uses `microsoft-ads`. OpenAI Ads, or ChatGPT Ads, uses `chatgpt-ads`. Amazon's Sponsored Products, Sponsored Brands and Sponsored Display use `amazon-ads`. Google Ads and LinkedIn Ads use `google-ads` and `linkedin-ads` respectively. All six of these skills ship in the Windsor.ai for Paid Media plugin.